`resources/directory/read`, defined in SEP-2640 (the Model Context Protocol Skills Extension, Final, created 2026-04-23), returns all direct children of the requested directory in a `resources` array. Files come with their ordinary resource metadata, and subdirectories come marked `mimeType: "inode/directory"`. For an empty directory the array is empty. The method does not recurse, so a client that wants a subdirectory's contents calls it again with that child's URI.